The checklist for the `incident-investigate` skill in Anthropic's claude-tag-oncall plugin states that "A retry that worked is evidence, not a fix." When re-running the failed thing made it pass and nothing else changed, the underlying cause, such as a race or a dependency blip, is still there and will be back. The checklist says to report such an issue as unresolved with the retry noted, and never to close it on the strength of the retry.